Spanish, Catalan and English are the languages in which approved product sources exist for one insurance connector in the Claude marketplace. A user who writes in a different language may still be served, since other compatible languages may be supported when the responses stay grounded in ARAG-approved documentation. This language arrangement applies to the ARAG Spain connector, listed as ARAG Spain Insurance Products.